The `rfq-to-quote` skill in Claude for Manufacturing requires no connectors. Where they are connected, it reads Microsoft 365 and either NetSuite or Infor M3, and it uses Autodesk Fusion for the design step and CAM hours, which needs the desktop app open with the connector. Without any connector, it runs on a pasted RFQ (request for quote) and file exports, and it labels every missing piece. The RFQ and its drawings can arrive as PDF, XLSX, DOCX, image, email body or STEP.